While connecting Claude to a factory's maintenance-ticket server, a developer adds a line for the company's outbound web gateway to the proxy settings, guessing at the key name. The container then refuses to start.

Two things went wrong in this Claude Enterprise install of the MCP tunnel stack. First, the proxy settings (`routes`, the `upstream.*` fields, and `log_level`) configure `mcp-proxy`, the stack's own proxy that connects to MCP servers. They don't configure a forward proxy such as the company's outbound gateway. Second, `mcp-proxy` doesn't start when its configuration holds an unrecognized key, so a guessed or misspelled name is enough to stop it.

The fix is to remove the unrecognized key and apply the change. Very little is mandatory: only `routes` is required. In field names such as `upstream.allowed_ips`, the dot marks a nested key, so `allowed_ips` is written beneath `upstream`.